Workspace geo on Claude Platform on AWS isn't a setting that you pick. In Claude data residency, the term means where data is stored at rest and where endpoint processing such as code execution occurs. Claude Managed Agents sessions on this platform run with an effective workspace geo of `"us"`, which is also the only workspace geo currently available. The separate `inference_geo` parameter, which controls where model inference runs, is available on Claude Platform on AWS.